**Q: I have a full year of Claude Code sessions on this laptop. Should I start the Receipts plugin and go get lunch, or is it quick?**

A: It's quick, by the plugin's own account. The README for Receipts, the plugin that generates a personal Claude Code impact report from your session transcripts, says that a run takes a few seconds. It gives two reference points: about 1 second for a week of history and 5 seconds for a year. Going by those figures, a report over your whole year of sessions would finish in roughly 5 seconds, so there is no need to leave it running over lunch.